# Checklist: preparing a workstation to script the `ant` CLI

The Anthropic CLI, `ant`, exposes Claude API resources as shell subcommands. Some of its scripting behavior depends on the installed version, so these checks are worth making before sharing scripts across a team.

1. **Confirm 2.14.1 or later, and install `jq`, for live session loops.** The interactive loop for Managed Agents sessions needs both. It keeps the event stream on a file descriptor through process substitution, waits briefly, sends a message, reads events, and finally releases the descriptor:

   ```sh
   exec {stream}< <(ant beta:sessions:events stream --session-id "$SID" \
     --transform '{type,text:content.#(type=="text").text,err:error.message}' --format jsonl)
   # wait, send, read
   exec {stream}<&-
   ```

2. **Note which side of 2.17.0 the machine is on.** A failed request writes its method, URL and status to stderr. The error message joins them on stderr from 2.17.0 onward, while earlier releases wrote the message to stdout. Redirections written for one side may not catch the message on the other.

3. **Generate shell completion.** The command takes one of `zsh`, `bash`, `fish` or `pwsh`:

   ```sh
   ant '@completion' pwsh
   ```

   The single quotes are required protection: PowerShell reads a bare `@completion` as a variable and drops it from the command.

4. **Run a small smoke test.** One bounded list call is enough:

   ```sh
   FIRST=$(ant beta:agents list --transform id -r --max-items 1)
   ```

   List endpoints paginate automatically, and `--max-items 1` caps the total result at one entry with no pipe through `head`. The variable then holds the ID of the first agent.